**Q: What can I read back from an Anthropic organization webhook through Terraform?**

The `anthropic_beta_organization_webhook` data source in the Anthropic Terraform provider exposes nine read-only attributes: `created_at`, `description`, `disabled_reason`, `enabled_events`, `id`, `name`, `state`, `updated_at` and `url`. Two of them are timestamps in RFC 3339 format: `created_at` records when the endpoint was created, and `updated_at` records when it was last changed. `name` is a short label for the endpoint and `description` holds notes about it. Each of those two is an empty string when none was given. The signing secret is absent from the list because it is not an attribute, and Terraform does not store it.